An in-house employment lawyer at a retail chain reads a drafted policy and sees a note that one part relied on a stock setting rather than his company's own position. He wants future drafts to follow his position.

Such a note is how the `employment-legal` plugin in Anthropic's Claude for Legal works: according to its README, the skills (the workflows a user invokes) say when an output used a default that should be tuned. The fix belongs in the practice profile, the file that holds the plugin's configuration. He has three ways to update it:

1. Re-run setup, which is the cold-start interview: `/employment-legal:cold-start-interview`.
2. Edit the file directly at `~/.claude/plugins/config/claude-for-legal/employment-legal/CLAUDE.md`.
3. Tell a skill to record a new position.

The README says the profile improves as the plugin is used.